# How to stop self-hosted Claude Managed Agents on Kubernetes before an upgrade

Use these steps at the start of the maintenance window when you upgrade a Kubernetes deployment of self-hosted Claude Managed Agents to 0.20.0.

1. **Turn off automated sync** if Argo CD or a similar tool manages the deployment. Left on, it can revert your changes and restart what you stop. Keep it off until everything runs again and the tool's source matches what you deployed.

2. **Find the server's Deployment name.** If nothing prints, confirm that `kubectl` points to the right cluster.

   ```bash
   server=$(kubectl -n cma-server get deployment -l anthropic.com/role=server -o jsonpath='{.items[*].metadata.name}')
   echo "$server"
   ```

3. **Let sessions finish.** Stop your clients from sending messages. In a second terminal that points to your server, repeat this command until no session is running, and interrupt the agent of any session that doesn't finish:

   ```bash
   ant beta:sessions list --status running
   ```

4. **Handle workers that run outside the sandbox chart.** Stop each of their sessions gracefully, addressing the requests to your server and not to `api.anthropic.com`. Continue once no work item is `stopping`.

5. **Stop the dispatcher and the sandbox pods** from the first terminal. The dispatcher is the component that manages sandboxes. Run this block once per environment, and change only the namespace after `-n`:

   ```bash
   kubectl -n cma scale deployment cma-dispatcher --replicas=0
   kubectl -n cma wait --for=delete pod -l anthropic.com/role=dispatcher \
     --field-selector=status.phase=Running --timeout=2m
   kubectl -n cma delete pod -l anthropic.com/role=sandbox
   ```

6. **Stop the servers last.**

   ```bash
   kubectl -n cma-server scale deployment/$server --replicas=0
   kubectl -n cma-server wait --for=delete pod -l anthropic.com/role=server --timeout=90s
   ```

The database backup comes next.